A newly added global flag can stop Claude Code's Remote Control server from starting when it is placed before the `remote-control` verb, because Claude Code refuses every global flag in that position that it hasn't yet recognized as harmless. The refusal can last until a later release marks the flag harmless. Flags already known to be safe to drop get different treatment: the server starts and the flag is ignored, so it never reaches the sessions. That group includes `--model`, `--verbose`, and `--session-id` or `--plugin-dir` when a wrapper injects them.